Monthly is the suggested rhythm for minor versions of a marketplace Claude Code slash command, the releases that add backward-compatible features. Patches, which fix bugs, go out whenever they are needed. Major versions, which contain breaking changes, come once a year or as needed. The cadence is part of the version strategy in `marketplace-considerations.md`, a reference file of the command-development skill that Anthropic publishes within the plugin-dev plugin.